An archive of 700k words sits under the estimate of about 750k words per 1M tokens that holds for Claude Opus 4.6 and other models before Claude Opus 4.7. The same archive exceeds the newer estimate, which is roughly 555k words (2.5M Unicode characters) per 1M tokens. A separate rule of thumb puts 200k tokens at roughly 150k words. The gap between the two 1M estimates comes from the current Claude tokenizer, which arrived with Claude Opus 4.7.